**`Work.Stats` and `Work.List` in the Anthropic Go SDK**

`client.Beta.Environments.Work.Stats` calls GET /v1/environments/{environment_id}/work/stats and returns `*anthropic.BetaSelfHostedWorkQueueStats` for an environment's self-hosted work. `client.Beta.Environments.Work.List` calls GET /v1/environments/{environment_id}/work and returns a cursor page, `*pagination.PageCursor[anthropic.BetaSelfHostedWork]`. Both belong to the beta namespace of the Anthropic Go SDK, and both take `environmentID` as the string argument after the context.

```go
client.Beta.Environments.Work.Stats(ctx context.Context, environmentID string, query anthropic.BetaEnvironmentWorkStatsParams) (*anthropic.BetaSelfHostedWorkQueueStats, error)
client.Beta.Environments.Work.List(ctx context.Context, environmentID string, params anthropic.BetaEnvironmentWorkListParams) (*pagination.PageCursor[anthropic.BetaSelfHostedWork], error)
```